A fintech startup keeps its vetted Claude plugins in one GitHub repository, and the CTO, an Owner of the Team organization, wants other repositories refused when staff add them in claude.ai.

On Team and Enterprise plans, an Owner opens **Organization settings > Claude Code** and, under **Managed settings**, adds `strictKnownMarketplaces` (the allowlist), `blockedMarketplaces` (the blocklist), or both. A GitHub repository is identified by an entry like this:

```json
{ "source": "github", "repo": "your-org/approved-plugins" }
```

The CTO puts that entry in `strictKnownMarketplaces`. Developers will feel a side effect. Claude Code enforces the same lists on its own marketplaces, and Anthropic's official marketplace is included, unlike in claude.ai, where Anthropic-built marketplaces aren't checked. Any plugin a member installed in Claude Code from a marketplace the lists don't permit stops loading.